Subscribers who need a tax identifier in the billing details of a web-purchased Claude Pro, Max, or Ultra plan have a way to supply one. Timing matters, because billing detail changes reach only invoices issued afterward, and Anthropic cannot revise earlier invoices to include them. The detail to add to the paid Claude account is a tax or VAT ID.